Three assumptions fail when reading sessions retrieved through Anthropic's Compliance API: that Claude's thinking blocks are present, that on-device events are recorded, and that a cloud session lists all of Claude's input with every `user` message written by a person. Thinking is absent everywhere. Requests and responses without device activity describe a local session transcript, while missing messages and `user` messages with no human author are limits of a remote session transcript.